**Q: Walk me through what happens between sending a Messages API request with Agent Skills in `container` and the work getting done.**

Agent Skills are folders of instructions, scripts and resources, and they run through the code execution tool. With a model that supports Skills, such as `claude-opus-5-6`, the Skills listed in `container` load in four stages:

1. **Metadata discovery.** Each Skill's name and description go into the system prompt.
2. **File loading.** The Skill's files are copied into the container at `/skills/{skill-name}/`.
3. **Automatic use.** The model loads and uses a Skill when it is relevant to the request.
4. **Composition.** Several Skills work together on complex workflows, for example `xlsx` for analysis and `pptx` for slides.

The stages are the same for Anthropic's pre-built Skills and for custom ones.